**Forum thread: "Turned thinking off, but input tokens didn't shrink"**

> My Claude API chat runs on Claude Opus 5.5. After ten turns I switch thinking off to save money, and I resend the same history. Input is as large as before, though the old blocks have an empty `thinking` text. What am I paying for?

**Accepted answer**

You are paying for the earlier thinking blocks, which hold Claude's reasoning from previous turns. With thinking off, blocks from earlier turns can still stay in the context and be billed as input, and Claude Opus 5.5 keeps all earlier turns by default.

The empty text is misleading. A kept block is counted at the length of the full thinking behind it. As an example on the same model, a first request with 64 input tokens produced 505 output tokens, of which 163 were hidden thinking, and the next request came in at 583 input tokens.

You don't need to delete blocks by hand. Each model has its own default for which blocks remain, and thinking block clearing is the way to change it, in either direction. Clearing also covers progress updates.

Weigh two things first:

1. Clearing has a cache cost. Cached messages miss from the cleared block onward, while cached tools and system prompt are kept. With interleaved thinking, which puts blocks between tool calls, more of the cache can be invalidated.
2. Keeping has benefits. Retained blocks allow prompt cache hits across the conversation and don't harm model performance. Their drawback is the extra context window use.